Arjun has begun hand-writing key downloads, caching and signature math so his Node.js service can trust calls from Claude Code sessions in a self-hosted environment (public beta on Team and Enterprise plans).

Standard JWT libraries already cover the checks for `CLAUDE_CODE_SESSION_ACCESS_TOKEN`. In Node.js, `jose` handles fetching the JSON Web Key Set (JWKS), caching, and `kid` selection. Python teams can use `PyJWT` with its built-in JWKS client. Here `jwt` is the token after Arjun has required and stripped the `sk-ant-cc-` prefix, and the audience is his environment ID:

```typescript
import { createRemoteJWKSet, jwtVerify } from "jose";

const JWKS = createRemoteJWKSet(
  new URL("https://api.anthropic.com/v1/code/.well-known/jwks.json")
);

const { payload } = await jwtVerify(jwt, JWKS, {
  issuer: "ccr",
  audience: "ccpool_...",
  algorithms: ["ES256", "ES384", "ES512"],
});
```

Arjun's own code then rejects the token unless `payload["ccr:role"]` is `session_worker` and reads the creator from `payload.act`.